**Q: If none of the Bundles I can list through the Claude Tag API contain a plugin, is it safe to report that Claude won't load it in Slack?**

Not yet. Listing Bundles and reading their plugins can miss other places where a plugin is attached. These include:

* All of Slack
* A Slack workspace
* A Slack channel where an admin or a member added the plugin

Open claude.ai and remove the plugin from those places as well, because a clean result from the Bundle sweep doesn't cover them. After that, one caveat remains for your report: a session that was already running might keep the plugin. The Claude Tag API is in beta and can be used only by Claude Enterprise organizations.